**Incident checklist for an exposed token that Claude Tag uses: is "delete it from the Bundle" the whole list?**

It needs a second item: revoke the token at the service that issued it. A Claude Tag Bundle holds credentials so Claude can work with outside services from Slack. Deleting one through the Claude Tag API (beta, limited to Claude Enterprise organizations) ends the access it gave Claude within about a minute, but the service isn't affected. The secret continues to work there, so whoever obtained the leaked value can keep using it until you revoke it.

A complete checklist has both steps:

1. Revoke the token at the outside service.
2. Delete the credential from the Bundle, which can't be undone.